**The `system` role for facts that the application detects**

The `system` role can be used inside `messages` to report a state change that your application observed, on Claude Messages API models that support mid-conversation system messages, such as Claude Opus 5.6. The report is treated as an operator-level fact. Typical cases are files that changed on disk, an auto-approve setting that the user toggled, a different set of available tools, and a remaining token budget that dropped below a threshold.

```json
{"role": "system", "content": "utils.py changed on disk since it was last read."}
```